Whatever an organization calls its routes, whether `docs` or another label, Anthropic will see those names once a Claude Enterprise MCP tunnel comes online. Anthropic also receives the tunnel ID and two version values, one for the proxy and one for the client software. A Helm deployment adds a third version value, that of the chart. All of this is sent at connection time by the tunnel client.